**Sorting exercise with answers: where does this piece of information go in a Claude API agent?**

A warehouse logistics agent has four things it may need. None should be pasted into the system prompt mid-session or kept in full in every request.

**Item A: a long procedure for handling damaged pallets, needed occasionally.**
Make it a skill. Skills are folders, each holding a `SKILL.md` with task-specific instructions. The description of the skill is in context by default, and Claude opens the full file only when a task calls for it.

**Item B: schemas for a large set of carrier, dock and inventory tools, of which a request uses a few.**
Use tool search. Claude searches the available tools and loads just the schemas relevant to the request, so the whole set does not have to sit in context upfront.

Items A and B share one idea. Tool search handles tool schemas and Skills handle instructions, and both keep the fixed context small by loading detail on demand.

**Item C: a mid-shift instruction from the operator, "Dock 4 is closed", on a model that supports mid-conversation system messages.**
Append it to `messages[]` as `{"role": "system", ...}`. The cached system prompt is not edited, and a supporting model treats the message as an operator-authority instruction and not as user text.

**Item D: the same instruction, on a model without that support.**
Fall back to a text block in the user turn:

```
<system-reminder>Dock 4 is closed.</system-reminder>
```

The difference between the pairs is who decides when the information enters. For A and B, Claude loads the detail when the task makes it relevant. For C and D, the harness injects the instruction at the moment it changes, and model support determines which form it takes.